**Q: I'm the person who looks after our gateway. Our admin wants to manage Claude for Microsoft 365 from the Enterprise Admin Console and asked me whether the gateway is ready. What does it have to accept?**

Two things have to be in place before your admin turns on sign-in from the add-in. First, the gateway must accept members' tokens in the `Authorization: Bearer` form. Second, it must allow CORS (cross-origin requests) from this origin:

```text
https://pivot.claude.ai
```

The CORS configuration has to include the `authorization` header as well, so allowing the origin alone isn't enough. With console management, prompts from Claude for Excel, PowerPoint, Word, and Outlook still go to your gateway, and access is controlled there.